**Do I have to tell Claude to read our guidelines?**

Mei, a new backend engineer, starts every Slack request with "first read our contributor instructions", worried that Claude will otherwise miss them. With Claude Tag that preamble is unnecessary when the instructions live in the right files.

A Claude Tag session starts with no repositories checked out and clones one when the request names it. After the clone, these files load on the next turn:

- `CLAUDE.md`
- `.claude/CLAUDE.md`
- `.claude/rules/*.md`

Their guidance arrives without further prompting. Mei names the GitHub repository in her first message, in a channel where an admin has granted it, and keeps the team's conventions in those paths. A `CLAUDE.md` is guidance rather than a gate, so any label or check that is mandatory belongs in a repository rule.